Two admins of a help-desk product edit the same agent's settings at once. The second save fails, and the developer catches it by searching the error text for a particular phrase.

That match is fragile. Claude Managed Agents endpoints (beta, header `managed-agents-2026-04-01`) return HTTP status 409 with `error.type` of `conflict_error` when a request conflicts with the resource's current state. Updating an agent with a stale `version` is one such case, and it fits the second admin's save. The `message` text can change, so code should detect a conflict by status 409 and never by `message`.

A check in Python needs only the response's status code:

```python
def is_conflict(status_code):
    return status_code == 409
```

When it returns true, the app can fetch the agent again with `client.beta.agents.retrieve` and show the second admin the current settings.